**Cases versus reps in a hill-climbing eval**

Cases and reps are the two quantities that set the resolution of a Claude app eval used for hill-climbing, the repeated improvement of an app against its eval score. Cases are the distinct inputs, and reps are the repetitions of each one. One route is fifty-plus inputs with a random held-out slice, a randomly chosen portion kept aside. The other is fewer inputs with more reps. Both reach the same resolution.